To run a Python script that uses the Claude API SDK under the login of an `ant` CLI profile, load the profile's credential into the environment first. The SDK reads `ANTHROPIC_AUTH_TOKEN`, and `ANTHROPIC_BASE_URL` comes along if the profile has one. Because the lines arrive as plain `KEY=value` without `export`, they are wrapped in `set -a` and `set +a`:

```sh
set -a; eval "$(ant auth print-credentials --env)"; set +a
python my_script.py
```

Expect the value to expire soon, with no automatic renewal inside the variable. The command that supplies it is `ant auth print-credentials --env`.